**Clarifying questions and a running list of steps**

Results that arrive closer to finished, and a task that runs more independently, both come in part from answering Claude's opening questions. After a user sends the first prompt for audit preparation, Claude may ask about the scope and requirements of the audit, and afterward it may lay out its steps and mark each as done while working. This is what to expect from a Claude Cowork task in Claude Desktop.